**Personal settings files in Claude Code**

`.claude/settings.local.json` and `~/.claude/settings.json` are the two Claude Code settings files whose contents apply only to you. In Claude Code, the location of a permission rule or hook determines who is bound by it, so a rule placed in either of these files affects your own sessions and not your teammates'. The local file also fills up through normal use. When a permission prompt for a command appears and you pick **Yes, and don't ask again**, Claude Code writes the resulting rule into `.claude/settings.local.json`.